Federation with Anthropic builds on a SPIFFE deployment that is already working. Before a workload can authenticate to the Claude API through Workload Identity Federation, the deployment has to issue workload identities, and JWT-SVIDs (identities as signed JSON Web Tokens, the only SVID type accepted) have to be available to the workload. The deployment also has to cover the workloads that will call the Claude API with registration entries.